A company with repositories on both `git.example.com` and `eu.git.example.com` has to name the two hosts separately on a self-hosted Claude Managed Agents server. The parent entry doesn't cover the subdomain, and a wildcard pattern isn't available. Written without a port, each host is reachable on 443; an entry that carries a port permits only that one. These hostnames belong in `git.allowed_hostnames` (`CMA_GIT__ALLOWED_HOSTNAMES`). Until an operator fills it in, the server turns away every repository, because there is no default list.